Comparing three ferry operators side by side, a trip-planning agent has so far loaded each site over the previous one and lost its place every time. The developer wants several pages open at once.

The browser use tool on the Claude API includes four tab management members, all enabled by default. `new_tab` opens a tab and makes it active, and `list_tabs` reports the inventory; neither takes input. `switch_tab` activates a tab and `close_tab` closes one, and both require `tab_id`. The application answers a successful call to any of them with exactly one `browser_state` block, adding no text or image:

```json
{
  "type": "browser_state",
  "tabs": [
    { "tab_id": "tab-1", "title": "Documentation", "url": "https://example.com/docs", "active": true },
    { "tab_id": "tab-2", "title": "Pricing", "url": "https://example.com/pricing" }
  ]
}
```

`tabs` lists every tab open after the call, and the API renders from it the text that Claude reads.